**Q: Experienced Rust dev here. What's a compact way to stop repeating text-plus-JSON result construction in every `rmcp` tool?**

Put it in a helper. The Model Context Protocol weather server example for Rust uses `dual_channel_result`, which accepts the display text and anything that implements `Serialize`:

```rust
fn dual_channel_result(
    text: String,
    structured: impl Serialize,
) -> Result<CallToolResult, ErrorData> {
    let value = serde_json::to_value(structured).map_err(|e| {
        ErrorData::internal_error(format!("failed to serialize structured content: {e}"), None)
    })?;
    let mut result = CallToolResult::success(vec![ContentBlock::text(text)]);
    result.structured_content = Some(value);
    Ok(result)
}
```

The function converts the data to a JSON value, creates a success result holding the text, and then sets `structured_content`. Its return type is the same as a tool method's, so the example's `get_alerts` tool ends with `dual_channel_result(text, &alerts)`.